Someone who has learned to give Claude individual tools, or to work with the Model Context Protocol (MCP), might still want a way to hand Claude the instructions for a task together with the code and resources that go with them. A unit that joins all three operates at a higher level than a standalone tool does. Claude Skills are that unit, and the bundling of instructions, code and resources is what distinguishes them from single tools.